The Common Room plugin for Claude can build targeted prospect lists, generate weekly briefings for every upcoming call, and create strategic account plans. According to its listing in the Claude marketplace, all of these are grounded in real signal data drawn from product usage, engagement and intent signals. The listing's stated result is that every output reflects what is actually happening in the user's accounts.